**What actually shows up in the Claude chat when you use Scriptivox?**

Four things appear in the chat with the Scriptivox transcription plugin. The first is the transcript together with its audio, where clicking a line starts playback from that point. The second is a progress display while a file is being transcribed. The third is your library of past transcripts. The fourth is a subtitle editor, which downloads its result in either of two subtitle file formats, SRT or WebVTT. A quote can therefore be checked against the recording, and subtitles edited and downloaded, from within the conversation.